A researcher assembling studies for a meta-analysis wants to know what kinds of mistakes a check against raw data can turn up before he spends an afternoon on it.

Claude Academy's example of checking a mouse sleep deprivation paper in Claude.ai gives a concrete picture. Given the manuscript and its data, Claude found that the paper stated n=12 per group while the data showed n=11 for controls. It caught an unpaired t-test used on before/after corticosterone measurements from the same mice, where a paired test gave p<0.001 against the reported 0.003. It found imprecise p-values: 0.004 reported against 0.0001 calculated for target quadrant time, and 0.02 against 0.026 for Day 5 latency. The methods described unpaired t-tests although the corticosterone data were paired samples. He can request the same check by uploading his paper with its data files.